A Claude Design project that nobody has moved yet still works at claude.ai/design, and it will continue to until the standalone site closes on December 14, 2026. Its user can also find it from inside Claude, provided it is among their 300 most recent, although it opens in the standalone version. That list is on the Artifacts page.